Which Claude models can write up to 300k tokens of output in a batch request? Claude Haiku 5.5 can, and so can Claude Sonnet 4.6, Claude Sonnet 5 and Claude Sonnet 5.5. Among Opus models, the capability covers Claude Opus 4.6, Claude Opus 4.7, Claude Opus 4.8, Claude Opus 5 and Claude Opus 5.5. For every one of them the larger limit is a beta capability of the Message Batches API, and it is turned on with the `output-300k-2026-03-24` beta header.